`coworkTabEnabled`, `chatTabEnabled` and `chatAdvancedFileAnalysisEnabled` were deprecated for third-party (3P) deployments in Claude Desktop v18.57950.1 (2026-12-08). The release announced that the app would stop reading them at 12:00 PM PT on December 17, 2026. Where these keys kept both Chat and Cowork off, both would turn on at that time, or when the settings were removed, unless `desktopHome` was `off`.